**Version needed for certificate variable handling with Anthropic-managed git**

Claude Code v2.1.283 is the minimum version at which a self-hosted runner applies its own treatment to git's certificate variables for connections that carry a session's token to Anthropic-managed git. Two conditions bring the treatment into play. The runner's sessions must use Anthropic-managed git (the Anthropic git proxy), and the runner's environment must set at least one of two variables: `GIT_SSL_CAINFO` or `GIT_SSL_NO_VERIFY`. The feature belongs to self-hosted environments, which Team and Enterprise plans have in public beta.